**`user_profile_cleared`**

`user_profile_cleared` is an error in the Claude platform's Workspaces API, sent with HTTP status 400. It reports that an earlier delete of a user profile removed the profile from the Workspace, and that a user profile can't be attached to that Workspace again. The remedy is to create a new Workspace for the user profile. The details type is `UserProfileClearedErrorDetails`:

```
error_code: "user_profile_cleared"
```